Share chats is the admin setting that turns chat sharing on or off for an organization on a Claude Team or Enterprise plan. It lives in Organization settings > Data and privacy, in the Sharing section. Two other settings there, Share chats with everyone in your organization and Share chats externally, apply only while Share chats is on. Turning Share chats off also turns off Share chats externally, and people outside the organization don't get access back.